Deciding whether an artifact meets its criteria does not require knowing the reasons behind its design. An agent given that job therefore needs just the artifact, clear success criteria and tools for checking. The main agent supplies these once it has finished a unit of work and before it moves on to the next step, spawning the checker at that point. This is how Anthropic's January 2026 article "Building multi-agent systems: When and how to use them" describes implementing a verification subagent.